# How to submit a StockPilot solution: the commands

The submit-solution skill in the GitHub repository anthropics/cwc-workshops gives Claude the commands for packaging an attendee's work in the StockPilot agent-decomposition workshop. They follow a short feedback interview and run in this order.

**Review the changes.** Claude shows the attendee the diff of the starter agent and briefly goes over the tools dropped, the skills enabled and the subagent approach wired in.

```bash
git diff main -- agent-decomposition/agents/starter/agent.py
```

An empty diff means the starter agent was never edited, so Claude asks whether the attendee worked in a different file.

**Fetch the final eval score.** This pipeline picks the most recent `starter.json` report and prints its `score` field as a percentage.

```bash
ls -t evals/reports/*/starter.json | head -1 | xargs cat | python -c "import json,sys; d=json.load(sys.stdin); print(f'{d[\"score\"]:.0%}')"
```

**Commit and push.** The branch is named after the attendee, and the commit message records the subagent approach and the score.

```bash
git checkout -b solution/<their-name-or-handle>
git add agent-decomposition/agents/starter/agent.py
git commit -m "Workshop solution: <subagent approach>, <score>%"
git push -u origin solution/<their-name-or-handle>
```

Anyone without push rights to anthropics/cwc-workshops forks first with `gh repo fork --clone=false` and pushes to that fork.

**Open the pull request.**

```bash
gh pr create --title "Workshop solution — <name>" --body-file -
```

The body follows a two-part template. "My decomposition" lists the subagent approach, final eval score, tools dropped and skills enabled. "Workshop feedback" holds the hardest part, one thing to change and a free-text "Anything else" field.